Facets, QNXT, HealthEdge/HealthRules, Epic Tapestry, Availity and Plexis all sit on a SQL database, according to the LOAD-CLAIMS guide of the anthropics/healthcare fraud-detection skill. When a user names one of these products, Claude asks for a read connection and starts from the platform's known claim and line tables: `CMC_CLCL_CLAIM` and `CMC_CDML_CL_LINE` in Facets, for example, or `claim` and `claimdetail` in QNXT. If the user doesn't know the table names, Claude web-searches "<product> data dictionary claims tables".